**I've written OOXML for years, and the pitch-deck skill's XML reference shows a full table structure. So I can just paste that in to build a table from nothing, can't I?**

No. The PowerPoint XML Reference in the Pitch Agent's pitch-deck skill (anthropics/financial-services) says never to use direct XML to create tables from scratch. Its stated reason is that relationship management is error-prone and will likely corrupt the file.

Two more uses are on the same "NEVER" list. Initial shape creation is ruled out because of the risk of shape ID collisions, and so is anything you can accomplish with the python-pptx library. Create the table with python-pptx, then use the XML patterns for targeted modifications such as fine-tuning cell formatting.